**What does "registering a tracer provider" actually mean in Ruby, and when in startup should it run if I want my Claude API calls traced?**

It means running an `OpenTelemetry::SDK.configure do |config| ... end` block. That block registers the OpenTelemetry tracer provider used with the Anthropic Ruby SDK, and inside it you attach a span processor. Timing has one rule: the registration must happen before the first Anthropic SDK call that should be traced.

```ruby
require "anthropic"
require "opentelemetry/sdk"

OpenTelemetry::SDK.configure do |config|
  config.add_span_processor(
    OpenTelemetry::SDK::Trace::Export::SimpleSpanProcessor.new(
      OpenTelemetry::SDK::Trace::Export::ConsoleSpanExporter.new
    )
  )
end

client = Anthropic::Client.new
```

This version prints each span to the console. Find the earliest Claude request you want to see in a trace, and make sure the `configure` block runs ahead of it.